**The `rbac_group_ids[]` filter**

`rbac_group_ids[]` restricts the Claude API's beta Get Cost By Dimension report to usage attributed to given RBAC (role-based access control) groups. It takes tagged IDs of the form `rbac_group_...` or bare group UUIDs. A row matches when the user was a member of any listed group on the UTC day the usage occurred. Usage without group attribution never matches. The filter cannot be combined with grouping by a tag, and organizations with HIPAA readiness enabled cannot call the endpoint.

```http
GET /v1/organizations/analytics/cost?starting_at=2026-09-01T00:00:00Z&rbac_group_ids[]=rbac_group_...
anthropic-beta: analytics-usage-cost-2026-08-24
```